**The `workspace_id` filter and `group_type` query parameter in the Admin API**

`workspace_id` still works as a filter on the Claude Admin API's API key list endpoint in version `2026-10-21`, and `group_type` still works as a query parameter on the rate-limit list endpoints. Both inputs are unchanged from `2023-06-01`. Only the response fields that shared those names were replaced: API keys now report `scope`, and rate limits now report `group.type`.